**Handing a task to Claude Code and getting your terminal back**

When a job like investigating a flaky test shouldn't occupy your terminal, Claude Code can run it as a background agent and return control right away. Launch it with `--bg` or its long form `--background`:

```bash
claude --bg "investigate the flaky test"
```

The output shows a session ID plus the management commands for that session. A workspace trust check on the directory happens before anything begins. Leave out `-p` (`--print`), because it is incompatible with this option.